**Q: How does Scholar Sidekick tell me if a paper has been pulled, and where does that information come from?**

Scholar Sidekick, an MCP plugin in the Claude marketplace, has a tool named `checkRetraction` for this purpose. It surfaces three kinds of notice: retractions, corrections and expressions of concern. A paper that was corrected or flagged with an expression of concern is therefore within the tool's scope, as is one that was retracted. The data comes from Crossref / Retraction Watch.

`checkRetraction` is a single-citation check, so it examines one citation at a time. It shares that limit with the plugin's other two checks, `checkOpenAccess` and `verifyCitation`, while the resolve, format and export tools accept batches.